**Helping Claude point at the right line**

Suppose Claude should add a comment below one particular line of a script, or reread only the middle of a long module. With the Claude Messages API text editor tool (`str_replace_based_edit_tool`), both requests are expressed in line numbers, through `insert_line` and `view_range` respectively. Claude can target them well when the application has numbered the file text that it sent back for the `view` command, as in `19:     for num in range(2, limit + 1)`, with `\n` between lines. This optional step is called prepending line numbers, and those two parameters rely on it.